**`httpx2>=2.0`**

`httpx2>=2.0` is the specifier to write when declaring `httpx2`, the HTTP library used by the `anthropic` Python SDK 1.x. The package has a version line of its own that begins at 2.0, separate from the numbering of `httpx`. The alternative is to match the version that `anthropic` resolved, checking with:

```bash
pip index versions httpx2
```

A specifier carried over from an old `httpx` pin, such as `>=0.27`, should never be used.